# Questions and answers: the `tools` parameter of the Claude Messages API

**Is `tools` required on `POST /v1/messages`?**
No. It is an optional array of tool definitions. When you include it, the response may contain `tool_use` content blocks, each representing the model's use of a tool.

**Who runs the tool after a `tool_use` block appears?**
For client tools, you do, using the input the model generated. You can then send the output back in a `tool_result` content block, although that step is optional.

**Does every tool follow that pattern?**
It doesn't. The API distinguishes client tools from server tools. The run-and-return flow describes client tools, and each server tool, the web search tool for example, behaves in its own way.

**Must a tool correspond to a real function?**
Running client-side tools and functions is one use. A tool also works more generally whenever you want output in a particular JSON structure.

**How is the bash tool declared?**
Both the type and the name are fixed values:

```json
{ "type": "bash_20250124", "name": "bash" }
```

**What name does the browser toolset take?**
It takes none. A single entry with the type `browser_toolset_20260801` declares the whole browser tool family.

**Can part of the browser family be withheld?**
Yes, through `configs`, which holds overrides keyed by member name. A disabled member is removed from the schema of the tool served to the model. This entry disables the member called `type`:

```json
{
  "type": "browser_toolset_20260801",
  "configs": { "type": { "enabled": false } }
}
```